**Code review: a deny list for telemetry destinations and workspaces**

The change under review targets Claude Platform on AWS. Its author wants to stop a role from changing workspaces or telemetry destinations, which export telemetry from the organization's workspaces. The proposed IAM deny list is:

```text
aws-external-anthropic:Create*
aws-external-anthropic:Update*
aws-external-anthropic:Delete*
```

**What it blocks.** Under `/v1/organizations/telemetry_destinations`, the patterns match `CreateAccountTelemetryDestination` (`POST`), `UpdateAccountTelemetryDestination` (`POST /{id}`) and `DeleteAccountTelemetryDestination` (`DELETE /{id}`). Under `/v1/organizations/workspaces`, they match `CreateWorkspace` (`POST`) and `UpdateWorkspace` (`POST /{id}`).

**What it misses.** `POST /v1/organizations/telemetry_destinations/{id}/test` uses `TestAccountTelemetryDestination`. On `/v1/organizations/telemetry_destinations/{id}/workspaces/{workspace_id}`, `POST` uses `AddTelemetryDestinationWorkspace` and `DELETE` uses `RemoveTelemetryDestinationWorkspace`. Those two apply to the workspace in the route, and only on a destination whose **Workspaces** option is **Selected**. Finally, `POST /v1/organizations/workspaces/{id}/archive` uses `ArchiveWorkspace`.

**Requested change.** Name the write actions directly:

```text
aws-external-anthropic:CreateAccountTelemetryDestination
aws-external-anthropic:UpdateAccountTelemetryDestination
aws-external-anthropic:DeleteAccountTelemetryDestination
aws-external-anthropic:TestAccountTelemetryDestination
aws-external-anthropic:AddTelemetryDestinationWorkspace
aws-external-anthropic:RemoveTelemetryDestinationWorkspace
aws-external-anthropic:CreateWorkspace
aws-external-anthropic:UpdateWorkspace
aws-external-anthropic:ArchiveWorkspace
```

**Reads are untouched by the revised list.** These are `ListAccountTelemetryDestinations` (`GET` on the collection), `GetAccountTelemetryDestination` (`GET /{id}`) and `ListAccountTelemetryDestinationWorkspaces` (`GET /{id}/workspaces`), plus `ListWorkspaces` and `GetWorkspace` for `GET /v1/organizations/workspaces` and `GET /v1/organizations/workspaces/{id}`. CloudTrail classifies all workspace and telemetry destination actions as Management events, its type for control-plane operations.